**Reading a 400 response when retrieving an External Storage**

A request to fetch one External Storage, the organization's own cloud bucket for inference data, may fail with HTTP status 400. To see whether the endpoint's specific error occurred, read `error.details.error_code` in the response body. General Claude API HTTP errors are possible on any method, this one included. The code specific to the beta Get External Storage endpoint is `invalid_storage_arn`.